**Update Federation Issuer and rule scopes**

The Claude API's beta Update Federation Issuer endpoint (`POST /v1/organizations/federation_issuers/{federation_issuer_id}`) edits a federation issuer, an external OIDC identity provider that the organization has registered. It normally takes an OAuth access token with the `org:admin` scope, but the federation rules that depend on the issuer also matter. If the issuer backs a rule whose scope is anything other than `workspace:developer` or `workspace:inference`, the update may require a Console session.